A careful engineer at a theater-ticketing cooperative has a habit for upgrades: leave the old release's files alone and edit only the new ones. Now the cluster's outbound proxy is changing as well, ahead of a move from 0.16.0.

That habit matches the usual practice for self-hosted Claude Managed Agents upgrades, but this case is an exception. On Kubernetes, new proxy or address settings for the dispatcher, the component that manages sandboxes, go into the sandbox values files of both releases. They are applied with the chart of the release that is running, and any `.spec.replicas` conflict has to be resolved.

This step comes after two others. The dispatcher and its sandboxes are stopped first, because a running dispatcher can delete sessions' files when its proxy or `ANTHROPIC_BASE_URL` changes. A session read through the new proxy or address must also have returned `200`.